A sales enablement manager sees her reps lose half a day assembling background before each big pitch. She asks whether any sales team has measured a real drop in that prep time.

Workato's own sales team did, according to Anthropic's case study. Using Claude connected to business systems through MCP, deal preparation fell from 3-4 hours to 45 minutes, which the case study reports as a 75% reduction. That time covers a comprehensive customer synthesis including analysis, strategy, dashboards and demo videos. A second change concerned quick lookups: research that had required 30 minutes of manual system checks per deal inquiry moved to real time through Claude's access to business systems. The case study adds that similar efficiency gains emerged across other functions at Workato.